Whether a team has to hand-write the logic for rendering Claude Managed Agents live previews is settled by its SDK language. The logic buffers streamed text fragments by `(event_id, index)` and replaces them with the final `agent.message`. With any SDK other than the Python, TypeScript or Go one, it is written manually on top of that SDK's generated event types. Those three already provide it in the form of an accumulator helper.